Who fixes an unreadable managed settings source in Claude Code depends on who administers the machine. An administrator has two options: repair the problem so the deployed source can be read, or remove it. Everyone else forwards the error text to the administrator. The problem to repair is the one given on the `Detail: <source>: <reason>` line of `Unable to read managed policy settings.` These steps are for non-timeout cases; a message saying `Reading them timed out` or `The read did not finish` calls for a retry first.